Code that works on one Claude model can run into breaking changes on another, so a switch to Claude Opus 5.6, Claude Fable 5.2, or Claude Mythos 5.2 begins with reading up on them. The place to look is the migration guides. A second check applies only if the organization has a zero data retention (ZDR) arrangement: ahead of any use of the model, it should look at that model's data retention requirements.